Turning the coding agent up to its most thorough setting gave a ski resort's web team mixed results. A tricky lift-pass pricing rewrite came back carefully checked. A request to change a footer link came back late, after a tour of the repository, with three files reformatted.

Both results are consistent with higher effort on Claude Fable 5. Effort balances intelligence against latency and cost, and higher levels often produce excellent verification behavior, sophisticated reasoning and the most rigorous output. On routine work, the same levels can lead Claude Fable 5 to gather context and deliberate beyond what the task needs, and to tidy or refactor unasked. The team can send routine edits to `medium` or `low` and, where effort stays higher, add a scope instruction:

```text
Don't add features, refactor, or introduce abstractions beyond what the task requires.
```